Elena Petrova has just taken over a project at a game studio from a colleague who moved on. The team's skill lives in the Claude API, but she has no local copy of what a particular revision contains and wants one on her laptop.

The endpoint she needs is Download Skill Version Content, part of the Claude API's beta Skills API. It is a GET request to the version's path with `/content` added at the end, and it downloads that skill version's content as a zip archive.

```
GET /v1/skills/{skill_id}/versions/{version}/content
```

Elena substitutes the skill's identifier for `{skill_id}` and the version she wants for `{version}`, then saves the result as a zip file. Without the `/content` suffix, the same GET path is a different endpoint, Get Skill Version.